The `updates` array of the `platform_google_managed_project_data_controls_updated` activity, returned by the Claude Compliance API at `GET /v1/compliance/activities`, holds one object per changed setting. Each object has a `type` of `"cmek_external_key_id"`, `"storage_bucket"` or `"unspecified"`, and a `region` code such as `us` that the setting applies to. The optional `current_value` is the setting value immediately after the change and is absent when the region has no value. The optional `previous_value` is the value immediately before the change and is absent when the region had none.